A physician reviewer at a payer disagrees with a drafted recommendation to hold a request for more records. He thinks the file supports approval, and he wants his change and his reason written down beside the original suggestion.

The Decision & Notification subskill of the Prior Authorization Review Skill, in Anthropic's anthropics/healthcare repository, handles this as an override. When he chooses Override, Claude is told to ask him to select a new decision (APPROVE/DENY/PEND) and provide a reason. The change is documented in an `override_info` record:

```python
override_info = {
    "override_applied": True,
    "original_recommendation": "[original]",
    "final_decision": "[new]",
    "override_reason": "[reason]",
    "override_date": datetime.now().isoformat()
}
```

The record keeps both the original recommendation and his final decision, along with the reason and a timestamp from `datetime.now().isoformat()`. The skill allows users to accept, reject or override any recommendation with documented justification.